**Comparing ways to obtain Voyage AI models for a planning doc. Besides the Atlas API key route, is there a cloud marketplace option to list?**

Add AWS Marketplace to your list. Voyage AI models are available there too, offered through MongoDB's seller profile, since the provider is Voyage AI by MongoDB. The deployment steps live in the MongoDB documentation, on the page "Deploy Voyage AI models using AWS Marketplace".

For the comparison, the other route works like this: you create a model API key in MongoDB Atlas and use it with the `voyageai` Python package, the official TypeScript client, or HTTP requests to the Atlas Embedding and Reranking API. Anthropic doesn't offer an embedding model of its own and suggests assessing several vendors for your use case.